**Briefing: the Phished plugin for Claude Code**

Phished is a plugin listed in the Claude marketplace on claude.com, at https://claude.com/marketplace/plugins/phished. The listing carries the label "Anthropic verified" and describes the plugin in one line: "Phished MCP plus reporting, simulation and risk-detection scripts for Claude Code".

That description names two parts. One is the Phished MCP, which shares the plugin's name. The other is a set of scripts of three kinds: reporting, simulation and risk detection. Claude Code is the product that the plugin is listed for.

| Item | Detail |
|---|---|
| Name | Phished |
| Type of listing | Plugin in the Claude marketplace |
| Label | Anthropic verified |
| Product it is for | Claude Code |
| MCP included | Phished MCP |
| Scripts included | Reporting, simulation and risk-detection scripts |